**Q: Session creation started getting rejected right after I added an MCP server to my agent. The environment is `limited`. What am I missing?**

Most likely the server's host is absent from `allowed_hosts`, the environment's host list. Claude Managed Agents (beta) runs a check at session creation when `allow_mcp_servers` is off, which is its default in a `limited` cloud environment. If an MCP server's host isn't listed, the request is rejected.

Add the host, provided you operate or trust that server, and keep `allow_mcp_servers` off. A listed host is also open to code in the sandbox. Expect the same check later: it runs again whenever a session update changes `mcp_servers`, so a server added to an existing session needs its host listed too.